**Leaving S3 for Cloud Storage begins with a conversation**

A team whose Claude workspaces write to an Amazon S3 bucket may decide it wants a Google Cloud Storage bucket in its place. The first move is to contact the Anthropic account team, not to follow the S3 replacement steps. The reason is that Anthropic restricts how many buckets there can be. This applies to customer-owned storage in Enterprise Frontier Safeguards (EFS), a feature that is still in beta on Claude Platform.